**Q: Approving or denying a limit request gives me "overage billing is not enabled for this organization". We never set up anything called overage billing. And what plans does this even work on?**

That message refers to usage credits. The approve and deny endpoints for spend limit increase requests in the Claude Enterprise Admin API (public beta) have two organization-level requirements, and each failure returns 400 with its own message:

- Organization not on an Enterprise plan: "this endpoint is not supported for this organization type"
- Usage credits not enabled: "overage billing is not enabled for this organization"

For your error, the fix is to turn on usage credits, which your Primary Owner can do under Billing settings in Claude. The other message means the organization needs a Claude Enterprise plan to use these endpoints.